Docker Compose deployments of self-hosted Claude Managed Agents are sized for dynamic workflows at the level of the host machine. Dynamic workflows, in beta, have the server run an agent-written script that starts many agents. If runs often approach 128 workflow agents at once, the per-server ceiling with the default `scheduler.max_concurrent_turns`, size the host so that each server gets 4 vCPUs and 8 GiB of memory, plus 1 GiB if you use the Files API.